A language-learning chat has a "think harder" button that doubles Claude's reasoning allowance for the next message. Logs show that right after each press, the conversation is written to the prompt cache again and nothing is read from it.

The button changes `budget_tokens`, the budget for extended thinking (deprecated) in the Claude API. A changed budget makes cached messages miss, and cached tools and system prompts can miss as well.

One Claude Sonnet 4.6 conversation, with a cache breakpoint in the first message, shows the pattern. Request 1, at a 4,000 budget, wrote 1,370 tokens. Request 2 kept 4,000, read those 1,370, and wrote 0. Request 3 went to 8,000, read 0, and wrote 1,370 again.

To keep cache reads, the app picks one `budget_tokens` value per conversation and holds it steady.